Joining a Zoom Video SDK session from a Linux GTK app happens in two steps in the Zoom plugin's SDK Wrappers and GUI Integration guide. Initialization comes first: `params.domain = "https://zoom.us";` is set on a `ZoomVideoSDKInitParams` object, and `m_sdk->initialize(params);` follows. The join comes second, once the `sessionName` and `token` fields of a `ZoomVideoSDKSessionContext` are filled in, through `m_sdk->joinSession(context);`. Both steps run in the `MainWindow` method `on_join_clicked`.